**Q: What can't I do in my Claude Code session while `/ship` or `/steward` is watching a PR? I'd like to keep working without killing it.**

The watch, Claude's ongoing work on the pull request, is tied to both your checkout and your session. In the checkout, it ends if you check out another branch or change git's settings, for example with `git push -u`.

In the session, it ends when:

* The session itself ends
* You start another watch, or a `/loop` with a task
* You run `/clear`, `/resume`, or `/branch`
* The session is in plan mode when Claude next checks the pull request

For your next change, use another folder, such as a second clone of the repository, with its own Claude Code session.